**Which Claude thinking type reasons about tool results**

Reasoning after a tool result is useful when an agent has to interpret what a tool returned. In the Claude API, the deprecated extended type offers it only through a beta, although that type always thinks ahead of the first call. The other option reasons at either point as the situation demands: ahead of the opening call if the request warrants it, and following a result if the result does. All models that have this type behave that way, and its name is adaptive thinking.